`ANTHROPIC_BASE_URL`, `ANTHROPIC_API_KEY` and `ANTHROPIC_AUTH_TOKEN` must be unset in the terminal used for a Docker Compose rollback of self-hosted Claude Managed Agents. Otherwise Compose passes them to your server, which uses them for model calls. If the stack uses extra Compose files, list every file in `COMPOSE_FILE`, including `docker-compose.yml` and any `docker-compose.override.yml`. Export a custom project name as `COMPOSE_PROJECT_NAME`.

```bash
unset ANTHROPIC_BASE_URL ANTHROPIC_API_KEY ANTHROPIC_AUTH_TOKEN
export COMPOSE_FILE=docker-compose.yml:docker-compose.egress.yml
```